# Deal, explorer and portfolio tools compared in Morningstar Credit Analytics

Morningstar presents Morningstar Credit Analytics, its connector for Claude, as a way to bring the firm's investment data and independent research straight into AI workflows. The connector is powered by MCP, the Model Context Protocol, and Morningstar says that it supports investment decisions, due diligence and portfolio strategy. Its tools, the named functions available to Claude, include three groups that differ in size and in naming.

**The deal group** is the largest, with ten tools that all begin with "Deal." It opens with `DealSearch` and `DealDetail`. Three names refer to loans or bonds: `DealLoans`, `DealBonds` and `DealTopLoansSummary`. Four more are `DealLossForecast`, `DealCommentary`, `DealNoteworthyMetrics` and `DealBreakdowns`. The tenth is `DealSurveillanceDashboardUi`.

**The explorer group** has three tools, all in lowercase with underscores. Two names concern filters, `explorer_filters_get` and `explorer_filter_options_get`, and the third is `explorer_search`.

**The portfolio group** has four tools. The shortest name is simply `Portfolios`. Two share a stem and differ in their ending, `PortfolioIntelligenceData` and `PortfolioIntelligenceUi`. The fourth, `Morningstar-portfolio-analysis-tool`, is hyphenated.

Set next to each other, the groups show two patterns. The deal and explorer groups each contain a tool with "search" in its name, and the portfolio group has none. The deal and portfolio groups each contain one name ending in `Ui`, and the explorer group has none.